A substitute covering a seventh-grade science class has a few minutes before the bell and needs to know what the period covers and what to set out. In a science plan from Anthropic's `k12-lesson-plan-creation` skill, the first section, "At a glance," holds four things:

- The standard, quoted verbatim in a `special` callout.
- A one-line lesson arc that names the phases with their minutes, so the shape of the period is visible before any detail.
- The anchoring phenomenon, the observable event students work to explain, given as a title or brief description, or carrying a [suggested] flag.
- A materials list that names each item plainly, for example "Data-recording cards".

The substitute can read the arc to see how the time divides and then use the materials list to gather supplies.